A hobbyist writing a book club companion app in Python wants repeated prompt text to be reused across calls to Claude Opus 5.6, with the smallest possible code change, and wants to see the token counts afterward.

Automatic prompt caching needs one extra argument in the Python SDK. A top-level `cache_control` tells the Messages API to cache all content up to and including the last cacheable block:

```python
client = anthropic.Anthropic()

response = client.messages.create(
    model="claude-opus-5-6",
    max_tokens=1024,
    cache_control={"type": "ephemeral"},
    system="You lead thoughtful book club discussions about classic novels.",
    messages=[
        {
            "role": "user",
            "content": "Suggest discussion questions for 'Middlemarch'.",
        }
    ],
)
print(response.usage.model_dump_json())
```

The argument sits beside `model`, `max_tokens`, `system` and `messages`, not inside any of them. The final line prints the response's token usage as JSON. Subsequent requests with the same prefix reuse cached content automatically.